A plugin registers itself ten turns into a Claude API conversation, and the harness now has one more tool definition to send. The addition leaves earlier reasoning valid under preserved thinking, the API's verification of replayed thinking blocks, when two conditions both hold. Nothing has referenced the new tool up to that point, and its definition is flagged as deferred. The flag that does this is `defer_loading: true`.